The Boolean `read_only` (Java, PHP: `readOnly`; C#, Go: `ReadOnly`) appears on each Bundle credential that the Claude Tag API returns. When it's `true`, the API still lets you read the credential. It rejects an update and it rejects a delete, in both cases with `400` and the code `credential_read_only`. Changing or removing the credential is then a job for people working in claude.ai. The Claude Tag API is a beta feature that only Claude Enterprise organizations can use.